**The threshold ladder: which Claude Opus, Fable and Mythos models will cache a prefix of your size?**

Measure the stable part of your prompt, the tokens up to the `cache_control` breakpoint, and find the highest rung it reaches. Claude prompt caching works on the models at that rung and every rung below it.

**Rung 1, from 512 tokens.** Claude Opus 5.6, Claude Opus 5.5 and Claude Opus 5 begin here, along with Claude Fable 5, Claude Fable 5.1, Claude Fable 5.2, Claude Mythos 5, Claude Mythos 5.1 and Claude Mythos 5.2. Check the prompt caching docs before relying on these values.

**Rung 2, from 1024 tokens.** Opus 4.8, Opus 4.1 and Opus 4 join.

**Rung 3, from 2048 tokens.** Opus 4.7 and Mythos Preview join.

**Rung 4, from 4096 tokens.** Opus 4.6 and Opus 4.5 join last.

The rungs don't follow release order. Opus 4 caches shorter prompts than Opus 4.5, and Opus 4.8 sits on the same rung as Opus 4.1.

A model swap is a move to another rung, with no code change involved. A 3K-token prompt stands on rung 3, so it caches on Claude Opus 5 and Opus 4.8 and silently fails to on Opus 4.6. The same prompt caches on Sonnet 4.6 and not on Haiku 4.5. Going from Opus 4.8 to Claude Opus 5 halves the requirement from 1024 to 512, and prompts that used to be too short start producing cache entries.

The ladder holds on every platform where a model is available. Amazon Bedrock users should also consult AWS's prompt caching documentation, which the docs name for per-model minimums, failure behavior and usage-field names.